**Q: A plugin keeps drawing a strip above my Claude Code prompt and it's in my way. Can I hide it?**

Yes. That strip is the band, an area above the prompt where mods (plugins that draw interface) can show content. In the terminal, while a mod draws there, you can collapse the band to one row in either of two ways:

* Click the `[-]` mark, which Claude Code draws at the right end of the expanded band's first row. Clicking works in fullscreen rendering.
* Press Ctrl+X then Ctrl+A. This works whether the prompt, the band, or a pane has keyboard focus.

If you'd prefer different keys, bind them through the `abovePrompt:toggle` action.